**Q: I'm curious what debugging looked like at T-Mobile before Claude. Has anyone there compared the before and after?**

A: Jeff Simon, T-Mobile's Chief Information Officer, made that comparison in Anthropic's December 17, 2026 article. "Before we started working with Claude, tracing issues through a transaction flow would commonly take hours, if not days," he said. He described the earlier process as hand work: "They would have to manually go through logs, trace systems, transactions, but now using Claude and AI, we're able to do that in minutes." His remarks appeared in the article's discussion of MIRA, T-Mobile's Claude-powered system for investigating customer issues.